**The "good" one-level-deep `SKILL.md`, line by line**

Anthropic's "good" one-level-deep layout for an Agent Skill leaves basic usage instructions in `SKILL.md`, the main file, and adds a bold label and a direct link for each further topic:

```markdown
# SKILL.md

**Basic usage**: [instructions in SKILL.md]
**Advanced features**: See [advanced.md](advanced.md)
**API reference**: See [reference.md](reference.md)
**Examples**: See [examples.md](examples.md)
```

Its counterpart, the "bad" layout, is too deep. There `SKILL.md` points to `advanced.md`, which points to `details.md`, and only that last file holds the real information. Claude might read a file reached that way only in part.